**Can I switch off the Git size limits on self-hosted Claude Managed Agents by setting them all to zero?**

Only one of the two byte limits takes `0`. `git.max_session_transfer_bytes` (`CMA_GIT__MAX_SESSION_TRANSFER_BYTES`) caps the Git traffic that one server carries for one session, counting uploads and downloads together. Its default is `8589934592` (8 GiB), `0` means no limit, and any other value must be at least `1048576`. The other limit, `git.max_push_bytes` (`CMA_GIT__MAX_PUSH_BYTES`), caps what a single push can send. It defaults to `2147483648` (2 GiB) and has a minimum of `1048576`, so `0` is too low for it. To permit larger pushes, give it a higher number.